**New to Claude Managed Agents here. I created a session, got an ID back, and then nothing happened. Shouldn't the agent have started?**

Not yet. In Claude Managed Agents (beta), creating a session without `initial_events` only registers it, and no work begins. You have two ways to give the agent a task. One is to send a user event, such as a `user.message`, to the session you already have. The other is to put the first event in the create request using `initial_events`, an optional array of events sent to the session at creation. A non-empty `initial_events` list starts the agent loop in that same call, and the session is created directly in the `running` status. That field is `initialEvents` in Java and PHP, and `InitialEvents` in C# and Go.